AI context, in Anthropic's article on the MacCoss Lab's Skyline project, means the recorded project knowledge that Claude draws on, such as the CLAUDE.md file and skills that Brendan MacLean keeps in the pwiz-ai repository. According to the article, context, once built, is available to every contributor and persists across the project's lifetime in a way that human institutional knowledge never does. The point is made about open source projects in particular.